You can opt out of the secret-key search that accompanies Claude Code's security check for Claude Managed Agents (beta). If you say nothing, the check looks through the current folder's files for text resembling a secret key, then reports which files matched, by name only. Telling the skill not to search turns that part off. The behavior belongs to `/claude-api managed-agents-secure`, a read-only subcommand of the `claude-api` skill bundled with Claude Code.